**Continuing a refusal fails when the output has a set format**

An application that always adds a refusal's partial response to its retry will hit a 400 on requests that specified an output format. For those requests, the token is redeemed by sending the original body again, leaving the assistant message out. The setting responsible is `output_config.format`, and the error from the Claude fallback credit beta (`fallback-credit-2026-07-01`) reads `fallback_credit_token: the appended-assistant retry form is not available for requests with output_format set; resend the original request body (without the appended assistant message) to redeem this token.`